# Troubleshooting: traces or recordings vanish after moving to `anthropic` Python SDK 1.x

**Symptom.** A Python application was upgraded from `anthropic` 0.x to 1.x. It starts normally and Claude API calls succeed, but the SDK's requests are missing from tracing, or an HTTP stub no longer intercepts them. No exception is raised.

**Cause.** SDK 1.x sends requests through `httpx2`, a fork of `httpx`. Tools that observe or stub traffic by patching `httpx` still load, but they silently lose sight of SDK requests. This applies to OpenTelemetry's `HTTPXClientInstrumentor`, the Sentry `httpx` integration, `respx`, `pytest-httpx` and `vcrpy`.

**Fix.** Call `httpx2.alias_httpx()` before any of those libraries, or `httpx` itself, gets imported. For instrumentation, the place is the top of the application entry point:

```python
import httpx2

httpx2.alias_httpx()

# all other imports and instrumentation setup follow
```

With those as the first lines, a later `import httpx` hands back the `httpx2` module.

**What to avoid.** Replacing the tool with an instrumentation package named along the lines of `*-httpx2` is not the remedy. Before depending on any such name, confirm that it is a real, populated release.

**Follow-up symptom: `RuntimeError` from the alias call.** This means `httpx` or `httpcore` was imported earlier in the process. Move the two lines higher so that they execute first. A duplicated call is not the culprit, because invoking `alias_httpx()` a second time does nothing.